An hour of debugging has turned up nothing for a museum's developer. Her agent updates exhibit labels through an in-house function, one update appears frozen, and she has verified twice that the code handling that function is deployed and running.

Her agent is a Claude Managed Agents (beta) session on a self-hosted sandbox, and the function is a custom tool. The session shows `idle` with the stop reason `requires_action`. She read that state as proof that nothing serves the tool, which is only one of its causes. A call that needs her tool confirmation leaves the session in the same state, even when a worker or client is ready to serve the tool. Since the status alone can't separate the two cases, her next step is to see whether the label update is awaiting confirmation and, if it is, to answer it.